**Can someone lose the ability to use Sign in with Claude after they've registered with it? Trying to decide if a second login method is worth building.**

They can, so give every account another way to log in. Two situations cut off Sign in with Claude (a beta service). Some people in Claude Enterprise organizations can't sign in with Claude, even if that's how they signed up earlier. And anyone who deletes their Claude account can no longer sign in with Claude afterward.

You won't hear about the second case: Anthropic doesn't notify your app when a user deletes their Claude account. What happens to that person's account in your product is your decision.